Saturday morning at a hackathon, a team wants its sheet-music search tool talking to Claude from a laptop before lunch. One member proposes fetching a token by hand and pasting it into the code each time it stops working.

There's no need for that on Claude Models on Google Cloud (Anthropic managed). The SDK client gets its Google access token from Application Default Credentials (ADC), and one command sets ADC up for local development:

```bash
gcloud auth application-default login
```

A second command confirms that ADC is working by printing an access token:

```bash
gcloud auth application-default print-access-token
```

After that, the Python client `AnthropicGoogleCloud()` picks up the credential, provided the code passes no token provider or Google credentials object, since those take priority over ADC. The pasted-token plan would keep failing because access tokens are short-lived and should be generated when needed.